Both web addresses in her notes contain "slack.com", and the developer of a school bus delay notifier is unsure whether they are interchangeable when saving the dispatcher's login for the agent.

They serve different purposes in a Claude Managed Agents vault credential of type `mcp_oauth`. The `mcp_server_url` is the MCP server, and it sits directly in `auth`. The `token_endpoint` is the OAuth token endpoint, and it sits one level down, in the `refresh` hash. This Ruby hash is passed as `auth:` to `client.beta.vaults.credentials.create(vault.id, ...)`:

```ruby
auth = {
  type: "mcp_oauth",
  mcp_server_url: "https://mcp.slack.com/mcp",
  access_token: "xoxp-...",
  expires_at: "2026-04-15T00:00:00Z",
  refresh: {
    token_endpoint: "https://slack.com/api/oauth.v2.access",
    client_id: "1234567890.0987654321",
    scope: "channels:read chat:write",
    refresh_token: "xoxe-1-...",
    token_endpoint_auth: {
      type: "client_secret_post",
      client_secret: "abc123..."
    }
  }
}
```

For this Slack credential, `"https://mcp.slack.com/mcp"` is the server address at the top level, while `"https://slack.com/api/oauth.v2.access"` is the token address inside `refresh`.